**Q: The dry-run plan from `ant apply .` wants to create an environment from our Python team's conda file. Is that a bug?**

It is how the directory walk works. Anthropic's `ant apply` recognizes Claude Managed Agents resources partly by file and folder names, and other tools use the same names. Conda's `environment.yml` starts with `environment`, so it matches. Files directly inside a Kubernetes `deployments/` folder match too, and so can the files of a Claude Code plugin. Without `--dry-run`, approving that plan would have applied them.

Avoid the collision by naming only your own resource files instead of `.`:

```sh
ant apply --dry-run -v agents/summarizer.md environments/cloud.yaml
```